Planting tips for a seed catalog's 900 varieties have come back from a bulk Claude job. Before loading them into the shop, the developer needs two answers for each item: which variety it belongs to, and whether it worked.

In the Anthropic Python SDK, every item from the Message Batches API's `client.messages.batches.results(batch.id)` provides both. `result.custom_id` is the label of the request that produced the item. `result.result.type` reports the outcome: `"succeeded"`, `"errored"`, `"canceled"` or `"expired"`. Anthropic's end-to-end example touches `result.result.message` only for succeeded items and passes over the rest:

```python
results = {}
for result in client.messages.batches.results(batch.id):
    if result.result.type == "succeeded":
        msg = result.result.message
        results[result.custom_id] = next((b.text for b in msg.content if b.type == "text"), "")
```

Varieties whose requests had any other outcome get no entry in `results`, so the catalog can find them by looking for missing IDs.